The growth-pulse skill in Anthropic's Small Business plugin uses QuickBooks for realized revenue, and it places a limit on how the profit and loss (P&L) report is read. Claude is instructed not to take expenses or margin from the QuickBooks P&L summary and to total the rows instead. For the background, the skill points to Trap 2 in the shared file `../../shared/quickbooks-report-traps.md`.